**`send_(`: the send method of the Anthropic Ruby SDK**

`send_(` is how the send method is written in the Anthropic Ruby SDK. The name ends in an underscore because plain `send` would shadow `Kernel#send`, which is part of Ruby. Ruby code for Claude Managed Agents uses the underscored form everywhere the method is called. The SDK's `system_:` parameter follows the same convention for `Kernel#system`.

```ruby
send_(   # SDK form, with the trailing underscore
```